# Code review: adding sparse worktrees to a Claude Code project

A pull request tries to shrink the git worktrees that Claude Code creates in a monorepo. It overwrites `.claude/settings.json`, which previously held `permissions.deny` rules, with this content:

```json
{
  "worktree": {
    "sparsePaths": [
      "package.json",
      "packages/api",
      "packages/shared",
      "packages/web"
    ]
  }
}
```

**Restore the deleted key.** The `worktree` key belongs alongside existing keys such as `permissions.deny`. It should not replace the file.

**Drop `package.json`.** `sparsePaths` takes directories, not individual files. Root-level files, including `package.json`, `tsconfig.base.json`, and lock files, are always checked out anyway.

**Add `.claude`.** Root-level directories are not checked out automatically. Without this entry, the root `.claude/settings.json` and `.claude/rules/` are unavailable inside the worktree.

**Move `packages/web` to your local file.** You mentioned that only you need it. Commit the paths that everyone needs, and keep personal ones in `.claude/settings.local.json`. Lists merge across scopes, so a local file can add to the committed list but cannot take anything away. If `packages/web` is committed, teammates cannot remove it through their local files.

**Symlink `node_modules`.** `symlinkDirectories` points each worktree's `node_modules/` back at the main repository's copy instead of duplicating it on disk.

The revised file:

```json
{
  "permissions": {
    "deny": [
      "Read(./**/vendor/**/*)"
    ]
  },
  "worktree": {
    "sparsePaths": [
      ".claude",
      "packages/api",
      "packages/shared"
    ],
    "symlinkDirectories": [
      "node_modules"
    ]
  }
}
```

With this version, a new worktree gets `.claude/`, `packages/api/`, and `packages/shared/` rather than the full tree.